"Local session" is the Compliance API's term for a session that runs on a user's machine while that user is signed in with a Claude Enterprise account. Six product groups produce them: Cowork in Claude Desktop; Claude Code in the terminal, Claude Desktop, or an IDE extension; the Claude Science desktop app; Claude for Microsoft 365 in Excel, PowerPoint, Word, and Outlook; the Claude add-ins for Google Docs, Google Sheets, and Google Slides; and the classic side panel and scheduled shortcuts of the Claude in Chrome extension. Coverage of Claude Science, the Google add-ins, and Claude in Chrome is in beta.